With fast mode, a Claude model produces output at up to 2.5x higher speed. Two conditions apply. The pricing is premium, so the added speed costs more, and the feature works only on supported models, so it is not available across the whole Claude lineup. The 2.5x figure is a maximum. Fast mode belongs to the speed criterion in model selection on Claude Platform, which concerns how quickly a model needs to respond in the application.